**I'm new to this. Once I have the Slack plugin for Claude Cowork, do I need to learn special commands or sort out logins and message formatting myself?**

Using it starts with one step: connect your Slack workspace. After that, you interact naturally with your channels and conversations, for instance with a prompt like "Summarize the latest activity in #product". As for the technical chores, the Slack plugin's listing in the claude.com marketplace states that the plugin handles three things automatically: authentication, permissions and Slack formatting. By the listing's account, then, those three are the plugin's job, and your part is connecting the workspace and asking for what you want in natural language.